**Q: If I block a host in a Claude Tag Bundle attached to our whole Slack workspace, that block is final for every channel, right?**

No. In Claude Tag, a block is set by a Bundle Domain, the entry in a Bundle that allows or blocks requests in the sessions that can use the Bundle. A Bundle attached closer to the channel can override that block.

Bundles can be attached either to a Slack workspace or to a Slack channel. Your workspace Bundle can be used in the workspace and in every channel in it, but a Bundle attached directly to one channel is closer to that channel and can override the block there. To understand what happens in a given channel, look at the Bundles attached to the channel as well.